A recipe app's Go server has its Claude API key typed directly into `main.go`. The developer now deploys to staging and production with different keys and is tired of editing that line before each build.

The Anthropic Go SDK can pick the key up from the environment. Passing it explicitly looks like this, using the `option` subpackage:

```go
client := anthropic.NewClient(
	option.WithAPIKey("my-anthropic-api-key"),
)
```

Dropping that option changes where the key comes from. The SDK then falls back to the `ANTHROPIC_API_KEY` environment variable, which it reads through `os.LookupEnv`:

```go
client := anthropic.NewClient()
```

For the recipe app, the fix is to use the second form and set `ANTHROPIC_API_KEY` separately in each deployment. One binary then runs in both places, and no code changes between them.